**Can text on a web page hijack what Claude does in the browser demo? I've heard it can override the user.**

You heard correctly. The README for the `browser-use-demo` quickstart in Anthropic's `claude-quickstarts` repository, which names no particular model version, warns: "In some circumstances, Claude will follow commands found in content even if it conflicts with the user's instructions." As examples, it says instructions on webpages or contained in images may override user instructions or cause Claude to make mistakes. The README refers to this class of risk as prompt injection. Its suggestion is to take precautions that isolate Claude from sensitive data and actions.